**Saving a generated workbook as `outputs/budget.xlsx`**

Writing a Skill-generated spreadsheet to disk takes three moves: find its identifier, fetch its content, and store that content in binary mode. In the Excel example from the Claude Skills Cookbook (anthropics/claude-cookbooks), the identifier comes from a loop over `response.content` that looks for a `tool_result` block whose output contains a `file_id`. Once an ID is found, the Files API supplies the content, and the file is opened with `"wb"`. The call responsible for the download is `client.files.download(file_id=file_id)`.

```python
file_content = client.files.download(file_id=file_id)
with open("outputs/budget.xlsx", "wb") as f:
    f.write(file_content.read())
```